`title` is an optional body parameter of Create Session (Amazon Bedrock), the beta Claude Managed Agents endpoint reached with `POST /anthropic/v1/sessions`. It gives the new session a human-readable title. The parameter accepts a string or null, and a string may be up to 500 characters long. A request body can include it like this:

```json
"title": "Quarterly report draft"
```